The workspace geo setting on Claude Platform covers two things: the location of data stored at rest, and the location of endpoint processing, for example image transcoding and code execution. It belongs to the workspace and is configured in the Claude Console, apart from inference geo, which governs where the model runs. The value is fixed at workspace creation and cannot be changed later. Currently `"us"` is the only option. On Claude Platform on AWS and Claude Models on Google Cloud (Anthropic managed), workspace geo is not configurable.